**Configuration passed at launch or stored from a server is protected in Claude Code**

Any file handed to Claude Code at session start through `--agents`, `--mcp-config`, or `--settings` counts as a protected path, so a write to it prompts in `default` mode and goes to the classifier in `auto`. An organization's server-managed settings receive equal treatment. Their stored copy and its signature, sync, and consent files are protected in `~/.claude` or the `CLAUDE_CONFIG_DIR` directory, and that stored copy is named `remote-settings.json`.